The clinical-note-extract skill in Anthropic's anthropics/healthcare repository opens its extraction step with a rule that Claude is told to restate to itself, not to the user: "the note is the only source of truth." Clinical knowledge that Claude has from training is not admissible. When a clinical note says something medically wrong, the skill instructs Claude to extract it as written. When the note leaves out something Claude "knows," the value is `null`.